**Turning down a request for a higher spend limit through the Claude API**

When someone has asked for a higher spend limit and the organization wants to say no while the request is pending, the call needs that request's ID. The ID, a string, goes into the URL as the path parameter `spend_limit_increase_request_id`, and the path ends in `/deny`:

```
POST /v1/organizations/spend_limit_increase_requests/{spend_limit_increase_request_id}/deny
```

This Claude API operation is named Deny Spend Limit Increase Request.